**The token arrives, the result doesn't**

A tractor dealer's repair-manual assistant calls claude-sonnet-5-6 on the Claude API with the `fallback-credit-2026-06-01` beta. Refusals include a token and retries go through, yet the developer can't find any report of how a redemption went.

Fallback credit (beta) lets a retry on another model redeem a refusal's token, and four betas put the token fields on a refusal. Only `fallback-credit-2026-07-01` adds the object form and the outcome, which is the `usage.fallback_credit` object. The other three, `fallback-credit-2026-06-01`, `server-side-fallback-2026-06-01` and `server-side-fallback-2026-07-01`, give neither.

The fix is to adopt `fallback-credit-2026-07-01`. The request that might be refused needs one of the four betas, and so does the retry, but the two may differ. Avoid `server-side-fallback-2026-07-01` on Amazon Bedrock and Claude Models on Google Cloud (Google managed), where it returns a 400 error.